In a video production tool, an agent has started a script that renders a batch of trailers. An editor asks, "Which format did you pick?" Sometimes the answer comes at once and sometimes it comes minutes later. The developer suspects that messages are being lost and considers flagging every slow answer as a failure.

This timing is expected in a Claude Managed Agents session with async tools (beta, header `managed-agents-2026-04-01`). When a `user.message` event arrives while scripts are open, the agent can read it and respond before its scripts end, or it can read the message later. Its reply might not come until a script gives output. The editor's interface should therefore show the question as sent and allow for a delayed answer, since a gap alone doesn't show that the send failed.